**Anthropic Python SDK 0.45.0**

Version 0.45.0 of the Anthropic Python SDK, dated 2025-01-23, added citations as a Claude API feature available through the SDK. The release also gave the client support for the results endpoint. It came two days after version 0.44.0 (2025-01-21) and was followed by version 0.46.0 on 2025-02-18.